The `refusal` and `audio` fields under `choices[].message` have the status "always empty" in the Claude API's OpenAI SDK compatibility layer, which handles requests that an official OpenAI SDK sends to Claude. Reading them yields no refusal data and no audio data on any call. The request side is similar for audio: the `audio` request field is ignored, and a user content part with `type == "input_audio"` returns a 400 error. Supported fields in the same message object are `role`, `content` and `tool_calls`.